The word "think," along with its variants, needs care in prompts for Claude Opus 4.5 when thinking is turned off, because the model is particularly sensitive to it in that configuration. This matters for chain-of-thought prompting, where the prompt itself requests reasoning ahead of the answer. Three alternatives to try are "consider," "evaluate," and "reason through." A request could read, for example, "Evaluate both options, then give your final choice."